**Worked example: four offerings on Claude Platform**

An offering built on Claude is promptable when your customers (end customers) can give open-ended instructions and get open-ended output. Two questions settle the class: can end customers tell Claude what to do in their own words, and can they get back whatever they ask for? Yes to both means promptable. No to one or both means non-promptable, provided that the product enforces the no.

| Offering | Own words? | Any output? | Class |
|---|---|---|---|
| Coding assistant | Yes | Yes | Promptable |
| Meeting recap | No | Not needed | Non-promptable |
| Shopping assistant | Yes | No | Non-promptable |
| Fraud check | No | No | Non-promptable |

In the coding assistant, people ask for anything and receive the code that Claude writes, so nothing is limited. The meeting recap limits the instructions, because you write them and people get a summary. The shopping assistant accepts questions in people's own words but returns only your listings, which limits the output. The fraud check limits both sides: people make a purchase and see "approved" or "declined."

Now suppose that you offer Enterprise Frontier Safeguards (EFS) on Claude Platform through the coding assistant and the fraud check. With EFS, the coding assistant can serve only eligible end customers. The fraud check can serve others too, because a non-promptable offering with EFS on Claude Platform may serve all of its end customers. Eligibility is required only of those who store their own safety data and review their own Safety Cases.